When an administrator of Claude Desktop on third-party (3P) needs only to permit a folder, a plain string such as `"~/Documents/Claude"` is enough. Marking a folder read-only, or having it preselected for new tasks, calls for an object instead of a string. That object must give the location in `path`, which covers subfolders too. It can set `mode` to `ro`, where leaving it out means `rw`, and it can set `isDefaultSelected`. Both forms are valid entries in the `allowedWorkspaceFolders` list, which restricts the folders that users may attach.